Moving a memory file onto a name that is already taken should fail and leave the existing item intact. A handler for the Claude API memory tool reports this with `"Error: The destination {new_path} already exists"`. When the destination is free, the move goes ahead and the reply is `"Successfully renamed {old_path} to {new_path}"`. Files and directories both follow these rules, which belong to the `rename` command:

```json
{"command": "rename", "old_path": "/memories/draft.txt", "new_path": "/memories/final.txt"}
```